**Synced skills in Claude Code**

Synced skills are the skills enabled for a user's claude.ai account that Claude Code loads with no setup. A skill is a set of instructions that Claude uses when relevant or that a person invokes with `/skill-name`. Synced skills load in Cowork sessions, in cloud sessions, and in terminal sessions signed in with a claude.ai account (terminal syncing requires Claude Code v2.1.273 or later). They come from three places: skills the user creates or turns on in claude.ai settings, skills the organization provides there, and Anthropic's built-in skills such as `pdf` and `xlsx`.